# Reading empty and absent values in Compliance API responses

The Compliance API lets Claude Enterprise organizations retrieve claude.ai chats and their files. Several of its responses contain blanks that are easy to misread.

**`"tags": {}` on a chat.** Tags are key-value labels that users set on a chat outside a project, in Claude Enterprise organizations that are eligible for them. List chats and Get chat messages both report them as an object from key to current value, for example `{"cost_code": "CC-4410"}`. The field is never `null`. An empty object can mean that nobody tagged the chat, but it also appears when:

- the chat sits in a project (the project's own tags never show up in this field, and the chat's tags come back if it leaves the project);
- the chat was deleted, which you can see from a populated `deleted_at`;
- the organization isn't eligible for tags.

**`"versions": []` on a Claude Docs document.** List code artifacts returns these documents with `artifact_type` equal to `claude_docs`. An empty `versions` list and a `published_version_id` of `null` are the normal shape for them.

**A file that a tool call mentions but no array lists.** A chat can continue in a session in the cloud, where a script might write intermediate files. Files that Claude never gives the user stay in the session. They are absent from `files` and `generated_files`, and there is no endpoint that downloads them.

**No record of network connections.** The API has no endpoint listing the connections that such a session attempts. What you can see of network activity is limited to the tool calls and results that the endpoints return.